**Claude's been working on my retirement model for a while. Am I stuck watching it?**

You're free to do other work. Financial modeling runs across many variables and scenarios, and while it's going you can start another task from the sidebar in Claude.

To know when to come back, keep an eye on the dot or icon beside the modeling task in the sidebar. It changes when that task needs your attention, so you can leave the financial analysis running and return to it once the indicator looks different.